**Briefing: Tooling for the Resume-Generator Demo's docx Skill**

The docx skill in the resume-generator demo (repository anthropics/claude-agent-sdk-demos) requires five dependencies, to be installed if they are not available.

| Dependency | Purpose | Install command |
|---|---|---|
| pandoc | text extraction | `sudo apt-get install pandoc` |
| docx | creating new documents | `npm install -g docx` |
| LibreOffice | PDF conversion | `sudo apt-get install libreoffice` |
| Poppler | pdftoppm, for converting PDF to images | `sudo apt-get install poppler-utils` |
| defusedxml | secure XML parsing | `pip install defusedxml` |

Two of these work together when Claude needs to analyze a Word document visually. The first command produces a PDF, and the second renders its pages as images named `page-1.jpg`, `page-2.jpg` and so on:

```bash
soffice --headless --convert-to pdf document.docx
pdftoppm -jpeg -r 150 document.pdf page
```

The `pdftoppm` arguments can be tuned. Resolution comes from `-r`, and `-r 150` means 150 DPI, a value that can be adjusted to balance quality against size. The `-jpeg` flag selects JPEG output, and `-png` selects PNG. A range is set with `-f N` for the first page and `-l N` for the last, so `-f 2` starts at page 2 and `-l 5` stops at page 5. The closing argument, `page`, is the prefix for output files.

For code that Claude generates for DOCX operations, the skill sets a style rule: write concisely, and avoid verbose variable names, redundant operations and print statements that aren't needed.